Rippit, a data platform plugin on the Claude marketplace, lets Claude aggregate, pivot and filter results across millions of rows. It also supports work on worksheets: Claude can enrich a worksheet and then export it. The export exists so that a worksheet prepared in Rippit can be put to use in other tools outside the platform.